# Support thread: making room for another Claude telemetry destination

**Question.** Our organization has seven active OpenTelemetry destinations (the OTLP/HTTP endpoints that receive Claude API spans) and three that we disabled months ago. Is there room for one more?

**Answer.** No. An organization can have 10 destinations, and disabled ones count toward that number. You have two ways forward.

*Delete an unused destination.* Go to https://platform.claude.com/settings/opentelemetry, make sure that the **Workspace** filter shows **All**, and click the destination. **Delete** is in the **More actions** menu. The same page has **Disable** and **Enable**, plus **Save** for changed settings.

*Reuse one.* Open a disabled destination the same way, edit it, save, and click **Enable**. If the **OTLP endpoint URL** gets a different host, you have to enter the header values again. A destination that also has a **Traces endpoint URL** needs that URL moved to the same new host, or cleared.

**Follow-up.** We added destinations one team at a time, and several point at the same collector with the same credentials. Can we combine them?

**Answer.** You can select up to 1,000 workspaces for one destination, so a single destination can cover all of those teams' workspaces. Update its **Workspaces** section, click **Save**, then delete the redundant destinations.

**Follow-up.** Will the other admins notice this cleanup?

**Answer.** They may see parts of it. Admins can get an email when someone adds a destination or changes where or what it sends. They can also get one when deliveries keep failing or when the API disables a destination. Adding and changing destinations requires the admin role in the Claude Console organization.